**Marketplaces**, in **Organization settings** of a Claude Team or Enterprise organization, lists every marketplace that supplies the organization's plugins. It appears as a tab of the **Plugins & skills** page or as a separate page, depending on the settings layout. Each entry shows the marketplace's sync status and its number of items. Selecting an entry opens that marketplace's own page, whose controls determine when it syncs and which availability its plugins begin with. Availability is the setting that decides whether members can see or install a plugin, get it automatically, or must keep it on.